Running Opus 4.6 with a 1M context window used to require extra usage in Claude Code, Anthropic's terminal-based coding agent. That requirement was lifted for three plans, Max, Team, and Enterprise, which were given the 1M window for Opus 4.6 as a default. The release that made this change was Claude Code version 2.1.75.